**Reading a vault, then changing it**

With a vault ID in hand, a developer working in Claude Managed Agents (beta) can both inspect and modify that vault, the container for credentials that Anthropic manages on their behalf. Sending `GET` to `/v1/vaults/{vault_id}` returns its details. Switching the method to `POST` while keeping the path as it is applies an update. The API calls the read GetVault and the modification UpdateVault.